**Q: conversation-quality in the Telnyx AI plugin can check p95 latency against a limit I pick, correct?**

Correct. In the Telnyx AI plugin, listed in the Claude marketplace, `conversation-quality` compares measured p95 (95th percentile) response latencies against a chosen threshold. Latency is one of its two jobs. The other is counting the errors that the records report. Both results come from interpreting synthetic Telnyx conversation quality records, which are the input that the skill's description names. The output therefore concerns reported errors and latencies as measured in those synthetic records.